**Finding out whether a Redshift statement succeeded**

Three statuses mark the end of a statement in the Amazon Redshift Data API: `FINISHED`, `FAILED` and `ABORTED`. Before reaching one of them, a statement passes through `SUBMITTED`, `PICKED` and `STARTED`, in that order. On failure, the SQL error message appears in `Error`; after a successful run that field is an empty string. A caller obtains both `Status` and `Error` by sending `{"Id": "..."}` to `DescribeStatement`, as the action reference in Anthropic's redshift plugin (claude-tag-plugins repository) explains.